Picking a Sonnet or Haiku model for a support chatbot that must summarize its own long conversations on the application's signal leaves five options on Google Cloud and on Anthropic-hosted Microsoft Foundry. The Sonnet choices are Claude Sonnet 4.6, 5, 5.5 and 5.6, and the single Haiku choice is Claude Haiku 5.5. This applies to Claude Models on Google Cloud (Anthropic managed), Claude Models on Google Cloud (Google managed) and Microsoft Foundry (hosted on Anthropic), where the feature, on-demand compaction, is a Messages API beta.